**Getting generated itineraries out as real files**

A travel-planning app has been asking its agent to print whole itinerary documents into chat replies, which the backend then cuts out and saves. The app runs on a self-hosted Claude Managed Agents server with a file store and sandbox copying turned on.

The Files API, in preview on self-hosted servers, removes the workaround: files the agent writes under `/mnt/session/outputs` can be downloaded. Once outputs have synced and errors are checked, list files scoped to the session and stream each downloadable one to disk. In the Python SDK, with the client pointed at the server:

```python
import os
from anthropic import Anthropic

client = Anthropic()
session_id = os.environ["SESSION_ID"]
betas = ["managed-agents-2026-04-01", "self-hosted-files-2026-12-09"]

for file in client.beta.files.list(scope_id=session_id, betas=betas):
    if file.downloadable:
        with client.beta.files.with_streaming_response.download(
            file.id, betas=betas
        ) as content:
            content.stream_to_file(file.id)
```

The `file.downloadable` test skips the app's own uploads, which appear in the same list.